**Why does one column of my hillclimb `report.html` show fractions while the next shows a plus-minus value? Looks like a formatting bug.**

Both formats are intended, and the metric type decides which one a cell gets. A rep is one repeated run of the same eval case. For a binary (pass or fail) metric with `reps > 1`, the hillclimb report shows the rep-level pass rate with the counts. A case that passed two of three reps reads `67% (2/3)`. For a float metric, the cell shows `mean ± sd`, the mean followed by the standard deviation.

So your fraction column belongs to a binary metric that was run more than once, and the neighboring column belongs to a float metric.